**Frustrating one: our embedded Zoom meeting interface renders fine in the browser, but nobody can actually get into the meeting. Where do I look?**

For "UI loads but cannot join", the Zoom plugin's Meeting SDK Web Component View runbook points to a wrong role, ZAK or password field, or to invalid meeting data. The role matters because the runbook's lifecycle calls for joining or starting with role-appropriate credentials. The ZAK is the credential it lists for host start flows when needed. The meeting identifiers it requires are `meetingNumber` and the password, so verify those values as well. This diagnosis comes from the runbook's fast decision tree, part of the Zoom plugin in Anthropic's `knowledge-work-plugins` repository.